**How can my UI know when to show a Download button?**

*I'm building a file browser over the Claude Files API. Some entries are uploads and some came from the code execution tool.*

Check the `downloadable` field in each file's metadata and show the button only when it is `true`. That holds for files created by skills or the code execution tool. Anything uploaded has `"downloadable": false`, and requesting its content returns a 400 error, so keep your own copies of originals if users need them back.

For a generated file, the Python SDK call is:

```python
file_content = client.files.download(file_id)

file_content.write_to_file("downloaded_file.txt")
```

The `file_id` of a generated file appears in the `bash_code_execution_tool_result` content block of the Messages response that created it.